**I searched my runner's log for `auto mode server check` and found nothing for my session. No `off` line means we passed, yes?**

No. A missing line makes the test inconclusive: it shows neither that auto mode's server-side classifier review reached the session nor that it didn't. On a Claude Code self-hosted runner (public beta on Team and Enterprise plans), look for the cause in four places:

1. The session: it must have run the command in auto mode on Claude Code v2.1.341 or later.
2. Your proxy or gateway, which may reject model requests that ask for the review.
3. Your wrapper script, which must keep file descriptor 3 attached.
4. The runner's `[runner:warn]` lines since it last started.

Remember that the log uses the session ID from the claude.ai/code URL with `session_` replaced by `cse_`.